**Walking `response.content` for a Skill's file ID**

`response.content` is the list of content blocks returned by `client.messages.create` in the Claude Python SDK, and it is where the file ID of an Agent Skill's output is found. The loop below checks two types before reading the ID:

```python
file_id = None
for block in response.content:
    if block.type == "bash_code_execution_tool_result":
        if block.content.type == "bash_code_execution_result":
            for output in block.content.content:
                file_id = output.file_id
```

The first check selects the tool result block, and the second confirms the type of that block's content. These are the result types that current code execution tool versions return.